**Worked example: from table rows to flags in an estate and tax brief**

This illustration follows the estate-and-tax-brief skill in Anthropic's Claude for Financial Advisors plugin. The household and its accounts are hypothetical.

The brief's comparison table has one row per account or position and four fixed columns, in an order that never changes so that an advisor reading it across households can scan it at a glance. Any extra value or note goes after Match?.

| Account / Position | Intended per plan | Actual titling / beneficiary | Match? |
|---|---|---|---|
| IRA | Current spouse as beneficiary | Schwab: IRA; client (owner); beneficiary is ex-spouse | No |
| Brokerage account | Held in the Smith Family Trust | Schwab: individual; client (owner) | No |

Each Actual cell names the system that returned the value. Because a custodian reports owners and their roles (owner, joint tenant, trustee), the cell lists them beside the registration. Since Schwab filled these cells, neither one also marks another system as pending.

The IRA row becomes a High flag: an ex-spouse still on file would actively misdirect the asset. An unfunded trust meant to hold a meaningful share of the estate, or a minor named with no trust/UTMA wrapper, would also be High; such problems fail silently.

If the Smith Family Trust is otherwise funded, the brokerage row is partial trust funding, which is Medium, like a wrong account type. Low would apply to a missing beneficiary designation where a plan default or contingent structure still applies, or to a minor documentation gap.

Both flags end the same way, with a recommendation that the advisor involve the household's estate attorney before advising the client on next steps, naming the attorney if a source names one. The skill offers that referral in place of a fix, even though the brief also carries a not-legal-advice note at the top.